**Q: I switched off "In files where you've opened Claude" in Excel on my Mac, but it's still on in Word, and on my other laptop. Bug?**

That is expected behavior. Claude for M365 saves **In files where you've opened Claude**, the switch that decides whether files with no auto-open value yet get set to open the Claude pane, in local storage with its other settings. It therefore applies only in the storage that the add-in is using, and it does not follow you to another device or browser.

It can also differ between Office apps on a single device. On macOS each Office app has its own storage, and on Windows two Office apps can have separate storage. Change the switch in each app and on each device where you want it off.